Omitting a nullable field and sending `null` for it are different requests to the Claude API, because `null` often clears a stored value. In the beta Rust SDK, you make that choice when passing an `Option` to the field's setter. If `None` should drop the field, call `.or_unset()` on the option. If `None` should go out as `null`, call `.or_null()`. Either method requires importing `anthropic::OptionExt`.